A second test of an LLM gateway's Auto mode checks in Claude Desktop may show no card even though the provider's review still isn't working. Selecting **Continue** suppresses the card for 24 hours across that user's sessions on that computer. The card in question is titled **Auto mode switched to its built-in safety check for this session**. For retests, the dependable evidence is the diagnostic report, produced through **Help > Troubleshooting > Generate Diagnostic Report** and **Export to file**.